**`instructionFiles: claude-md`**

`claude-md` is one of the four values of `instructionFiles`, the option of Claude Code's built-in agents-md plugin, which exists to read `AGENTS.md` files as project instructions. With this value selected, `CLAUDE.md` is the only instruction file loaded, and the Claude Code engine does that loading itself. The plugin contributes nothing in this mode, so no `AGENTS.md` is added by it.

```json
{
  "pluginConfigs": {
    "agents-md@builtin": {
      "options": { "instructionFiles": "claude-md" }
    }
  }
}
```